**New to plugin authoring. My Claude Code plugin only works if another plugin from our marketplace is enabled. Should my README tell people to install both?**

You can have Claude Code handle it. When your plugin needs another plugin from the same marketplace to be enabled, list that plugin in the `dependencies` array of your `plugin.json`. A marketplace is the JSON catalog that lists plugins and where to fetch each one.

Each entry in the array takes one of two forms: a bare plugin name, or an object with a semver `version` range. When a user installs your plugin, Claude Code installs the dependency and enables it too. Version ranges resolve against git tags, so the other plugin's author should tag releases if you declare one.